**I want a Claude Code slash command that reviews my code without editing it. How would you set that up?**

Use the read-only analysis pattern from the command-development skill in Anthropic's plugin-dev plugin. It combines a frontmatter setting with an instruction in the body:

```markdown
---
allowed-tools: Read, Grep
---

Analyze but don't modify...
```

The `allowed-tools` field lists only `Read` and `Grep`, and the text tells Claude to analyze without modifying anything. You replace the trailing dots with your own review criteria. The skill recommends this pattern for code review, documentation and analysis. Its `/security-review` example uses the same `allowed-tools: Read, Grep` line in its frontmatter.